Changing the default spend limit for a whole Claude Enterprise organization, for a seat tier, or for a group is done in claude.ai Organization settings. A script cannot make that change with `POST /v1/organizations/spend_limits`, since writes there apply to single members as per-user overrides. That restriction holds for the Spend Limits API as a whole, which offers no way to write defaults at any level.